**The contracts engine in anthropics/healthcare: an overview for contributors**

The contracts skill of Anthropic's healthcare plugin answers questions across a corpus of contract documents with verified citations. Its engine is a local MCP (Model Context Protocol) server. A developer-facing skill named `verify`, kept at `plugins/healthcare/skills/contracts/.claude/skills/verify/SKILL.md`, tells Claude how to drive that stdio server to confirm changes end-to-end. Its scope is limited to the plugin's `skills/contracts/` directory and `servers/documents/`.

The server lives at `servers/documents/src/index.mjs`. It is plain runnable `.mjs` with no build step and no bundle, so the source is the artifact that ships and an edit takes effect immediately. Typechecking runs tsc over the `.mjs` files via checkJs. From the contracts skill directory:

```
cd ../../servers/documents && bun run check
```

The same file has two ways of running. Invoked bare, it speaks MCP over stdio, and most changes can be exercised by sending it JSON-RPC, with no full /contracts session. Given a tool name and arguments, it runs one tool call without MCP:

```
node ../../servers/documents/src/index.mjs <tool> '<json-args>'
```

Result JSON goes to stdout. On error the process exits 1 and writes to stderr. Passing `<tool> -` makes it read the JSON from stdin.

State is kept in `~/.claude/data/healthcare/documents/data.sqlite`. The directory takes the server's name, `documents`, and not the skill's name, `contracts`. One database is shared across checkouts, and it is safe to delete; the schema version check tells users to do the same. Corpus names are stored in `corpus_documents.corpus`, and the `verify` skill says to query that column before assuming a name.